**A conversation about keeping EFS status current**

Priya had just joined a team whose product offers Enterprise Frontier Safeguards (EFS) to business customers on Claude Platform. She asked Tomas why the status job still ran for customers approved months ago.

"Approval can be taken back," Tomas said. "Anthropic can withdraw it and then refuse that customer's requests in a workspace with EFS on. Reading `programs.efs` on every user profile on a schedule shows us the change earlier than failed requests would. Our Go service sees it as `Programs.Efs`."

"Couldn't a webhook do that?"

"It helps us look sooner. We subscribed an organization webhook endpoint to **Program status updated** in the Claude Console. Through the API, you list `user_profile.program_status_updated` in `enabled_events`, or `EnabledEvents` in Go. The events don't cover every change, though, so the schedule stays."

Priya wondered whether they had needed to apply for webhooks. Tomas said an organization approved to offer EFS usually doesn't have to request access, and that organization webhooks are available on Claude Platform alone. If registration returns a 403 or 404 error, there are webhook registration fixes to follow.

"And when an event lands, we store what it says?"

"We fetch the user profile in `data.user_profile_id` and act on its `programs.efs`, which may be more recent than the event. A 404 there means the profile was deleted."

Her last question concerned the eligibility list. A long-standing customer was missing from the newest version. "Do we cut them off?"

"No. They were eligible when we first served them with EFS, so they stay eligible unless Anthropic tells us otherwise. We check for new versions and use them for customers we haven't marked yet."